**Q: Surely the MCP connector toggle in the Claude Console is a Messages API thing? My Managed Agents declare their MCP servers on the agent, so I expect they're exempt.**

They aren't exempt. While the organization setting **Allow access to the MCP connector** is off, Claude Managed Agents sessions can't use Model Context Protocol (MCP) servers.

You're right that the two products are configured differently. A Messages API request passes `mcp_servers` plus a matching `mcp_toolset` in `tools`, whereas Managed Agents declare MCP servers on the agent, and each session supplies credentials by referencing a vault. The one setting covers both.

It is on by default. An organization admin changes it on the Console's **Capabilities** page, and a change can take up to an hour to apply.